**Claude Code: plan inclusion and the 403 error**

Claude Code is included with paid Claude plans and with Console (API) access. Signing in with a work account handles SSO (single sign-on) automatically. Being on an eligible plan does not guarantee that login works right away, however. A 403 Forbidden after login usually means an admin still has to enable Claude Code for the workspace. A corporate proxy that interferes with the connection is the other possible cause.